**Direct messages that still get replies after channels go quiet**

Claude can fall silent in every channel of a Slack workspace and still answer a member in a one-to-one direct message. This happens after an Owner disconnects the workspace from Claude Tag. Channel responses end at once, while a direct message runs on the member's own Claude account and continues until the data deletion reaches the link joining that member's Slack and Claude accounts.